**Q: I've always taken the first item of `response.content` as Claude's answer in the Python SDK. A colleague says that's unsafe. Is it?**

Your colleague is right. Current Claude models may put a thinking block at the start of a Messages API response, so `response.content[0]` is not guaranteed to be the answer text. Filter on each block's `type` instead of relying on its position.

The Claude Cookbook's retrieval augmented generation guide (published July 2, 2024) uses a small helper for this, and applies it to the responses it gets from `claude-haiku-5-5`:

```python
def get_text(response):
    return "".join(block.text for block in response.content if block.type == "text")
```

The helper keeps only blocks whose type is `"text"`, skips a leading thinking block if there is one, and joins the text into a single string.